Subagents and the advisor tool are two Claude API cost levers that split work across models. A subagent, optionally on a cheaper model, handles one self-contained step with bulky intermediate results; avoid it when the deciding model needs that context to judge well. The advisor tool lets a cheaper driver model consult a stronger one, fitting workloads of mostly routine cases with a few hard ones. It works poorly when no cheap signal gates the consult, leaving the driver to spot hard cases itself.